**Why a malformed tenant allowlist header fails loudly in Claude for Government**

If a malformed allowlist were simply ignored, a proxy mistake could let all traffic through without anyone noticing. Claude for Government avoids that outcome for its tenant restrictions, which limit the tenants reachable from an agency's network. When the `Anthropic-Allowed-Tenant-Ids` header that the proxy injects is malformed, the request is rejected so that the misconfiguration becomes visible. The rejection is an HTTP 400 response with the error code `tenant_restriction_header_invalid`.